Orchard managers use a harvest planner in which Claude runs code to merge picking records into one table. When a manager asks a second question, the Go backend downloads that table and pastes its contents into the next prompt, which the developer considers clumsy.

Reusing the container, the workspace where code execution writes its files, removes the workaround. Since the planner loads no Agent Skills, the Anthropic Go SDK only needs the earlier container id, sent through the `OfString` variant of `Container`:

```go
// response is the earlier result; next is the follow-up anthropic.MessageNewParams
if response.Container.ID != "" {
    next.Container = anthropic.MessageCreateParamsContainerUnion{
        OfString: anthropic.String(response.Container.ID),
    }
}
```

The check matters because the ID is `""` when a response has no container. The same variant serves a continuation after a `pause_turn`. It is non-beta and works on `client.Messages.New`. A request that does use skills takes `OfContainers` instead, with the `ID` placed beside the same `Skills`.